# Walk-through: a Code session on Windows with Claude Desktop v6.28899.6

A developer used the Code tab of Claude Desktop v6.28899.6 (2026-11-20), which followed v6.28899.2 (2026-11-19) by a day. Three changes from those releases showed up during his work.

He had a plugin theme active. Themes had gained message styles and sound in v6.28899.6, yet the session stayed quiet at first. Audio began only when he pressed the speaker in the title bar of the session.

In a local session, he asked Claude to open an HTML report from the project. The preview followed the rules that v6.28899.2 had set for local files. Because Claude was the one that opened it, the file didn't load web content or follow links until he chose Load web content; opening the file himself would have had the same effect. A site embedded in the report showed as signed out, as it would for any site that an HTML or SVG file embeds or calls. When he later pointed Claude at a PDF, Claude only looked at it. Running code in a PDF, a picture or a video was no longer something that Claude did.

He then moved to a session in WSL (Windows Subsystem for Linux) and had Claude write an output file, which a second account was unable to read. Version 6.28899.2 had made files that Claude creates in WSL or over SSH follow a stricter login-shell umask, the mask that restricts permissions on new files, with the warning that other accounts might lose the ability to read them.